You can watch a customer-facing shopping agent and a store-side merchant agent work on your own machine before writing one yourself. Anthropic publishes both as open source under the name Claude for commerce, and the way to get them is to clone https://github.com/anthropics/commerce-agents from GitHub. Both agents then run locally. The blueprint is meant for forking and adapting to your business; it is a reference implementation, and is not offered as a hosted service or a supported product.